**Our MCP tunnel pointed at the wrong ID, and the correct tunnel's page in claude.ai doesn't list our connect token. What now? We run Docker Compose on two hosts.**

Ask an Owner or Primary Owner of your Claude Enterprise organization for a new connect token from the correct tunnel's page. Storing a new token is skipped only where the existing one is already on that page.

Timing differs between your hosts. The first host stores its new token now, during the credentials stage of the correction. An added host waits until a later step in deploying the correct value calls for it. With your own server certificate, for example, that step corrects `.env` on each added host with a wrong value and, for a new ID, stores a connect token there.